**I'd rather not keep bumping the timeout for a sluggish MCP server. Anything else worth trying?**

Raising `MCP_TIMEOUT`, the environment variable that extends the default 30-second connection limit, is only one remedy in the Claude Agent SDK. For an MCP (Model Context Protocol) server that needs more startup time, three other approaches are worth considering:

- Switch to a lighter-weight server if one is available.
- Pre-warm the server before you start your agent.
- Check the server's logs for the causes of slow initialization.

The 30-second default applies to stdio, HTTP, and SSE servers passed in `options.mcpServers`. If you do raise `MCP_TIMEOUT` as well, give its value in milliseconds.